**Troubleshooting: symptoms in Claude Enterprise after CMEK setup**

These entries apply to Claude Enterprise organizations that use a customer-managed encryption key (CMEK), an encryption key that the organization supplies for its Claude data.

**The Compliance API returns 503 Service Unavailable for a local session transcript.**
Transcripts from sessions on users' machines are encrypted with your key. When that key can't be used, the messages endpoint answers with a 503 in place of transcript content. Session metadata is still listed, so a session can appear in listings while its messages can't be read. Check whether your key is usable.

**Claude declines requests in Slack.**
This is expected. Claude in Slack is off under CMEK, even when an admin turns the product on. Claude Security (beta), Claude smart reports and the GitHub-based Claude Code contribution metrics (beta) are also off, and no organization setting restores them.

**A member can't share an artifact publicly.**
CMEK limits artifact sharing to your own organization.

**Members can't give a thumbs up or thumbs down.**
Response ratings are off.

**The skill and plugin security scanning setting won't turn on.**
It can't be enabled in a CMEK organization. Skills and plugins still install, but no scan runs on them.

**No OpenTelemetry data arrives from Cowork sessions in the cloud.**
That export is off. In the unified Claude experience, which combines chat and Cowork, the gap extends to cloud runs of scheduled tasks and to whatever part of a chat runs in the cloud.